Required tags on chats and sessions make Claude ask users for a value, such as a cost code, before work begins. A Claude Enterprise organization can require up to five of them, and each must be set to "Predefined values only." Claude asks before the first message of a new chat, Cowork task, or Claude Code session (version 2.1.345 or later in the terminal and VS Code), and when someone creates a routine. It does not ask in existing chats or in projects.